A newly hired park ranger, Luis, opens Claude Desktop at his agency for the first time and is unsure why a short code has appeared on screen. That code is the pairing code, part of the first sign-in to Claude Desktop with Claude for Government. The full sequence runs like this:

1. In Claude, select Sign in with your organization. Claude shows the pairing code and opens the browser.
2. In the browser, enter the work email, select Continue, and sign in as usual at the agency.
3. Read and acknowledge the system-use notification.
4. Check that the code in the browser matches the one in Claude, then select Approve.
5. Return to Claude. If it asks Luis to confirm the account, he checks that the email address is his and selects Continue.